A 200 response carrying a stop reason, with no switch to another model, is what a developer gets when safeguards flag a request and no fallback has been set up. The 200 status therefore doesn't by itself mean the request went through unflagged. This is the behavior of Claude Sonnet 5.5 and Claude Sonnet 5.6 on the Claude API before the customer has opted into and configured fallbacks.